A written AI policy can fall behind without anyone editing it. A triage result may class a new deployment category as conditional and require disclosure, a vendor AI agreement may allow data processing the policy never mentions, or an AI impact assessment may approve a new use case on condition of human oversight, all while the policy text stays the same. These are the three illustrations of drift given by policy-monitor, a skill in the ai-governance-legal plugin of Anthropic's claude-for-legal repository.